**The `anthropic::platforms::bedrock` module**

`anthropic::platforms::bedrock` holds the Anthropic Rust SDK's support for Claude on Amazon Bedrock (`bedrock-runtime`). A client built from it sends messages inside a Tokio async function: `MessageParam::user` creates the user turn, `MessageCreateParams::builder()` collects the request, and `create` is awaited.

```rust
use anthropic::{
    platforms::bedrock,
    types::messages::{MessageCreateParams, MessageParam},
};

#[tokio::main]
async fn main() -> anthropic::Result<()> {
    let client = bedrock::ClientBuilder::from_env()
        .region("us-west-2")
        .default_header("anthropic-version", "bedrock-2023-05-31")
        .build()?;

    let model = "global.anthropic.claude-opus-4-6-v1";
    let question = MessageParam::user("Hello, world");
    let params = MessageCreateParams::builder()
        .model(model)
        .max_tokens(256)
        .messages([question])
        .build();
    let message = client.messages().create(params).await?;
    Ok(())
}
```

The header line is required for models numbered 4.6 or lower.